If an assigned user opens Excel, Word, or PowerPoint soon after the administrator selects **Deploy** and finds no Claude add-in, the rollout may not have arrived yet. Reaching all assigned users can take as long as 24 hours, and restarting the Office application is sometimes needed before the add-in shows up. This timing applies to Microsoft 365 admin center deployments of Claude for Microsoft 365, the early access Office add-in in Claude for Government.